`output_config.effort`, when changed at the top level between Claude API requests, affects prompt caching just as a change to thinking parameters does: the messages cache is invalidated. Toggling thinking on or off has that effect on every model. One case is free: setting effort explicitly to the model's default value is equivalent to leaving it out, so pinning the default loses no cache hits.